A podcast-production tool uses self-hosted Claude Managed Agents on Docker Compose, and its developer is partway through a database restore. Some agents wrote show notes after the backup was taken, and the developer needs to find where those files live among the host's many Docker volumes.

Each session's `/workspace` directory has its own volume, named `<project>-ws-<session-id>`. A label filter narrows the list to just these:

```bash
docker volume ls --filter label=cma-server.workspace=true
```

The name supplies both the project and the session ID, the two values needed to copy files out. To see when a particular volume was created, run:

```bash
docker volume inspect <name>
```

Creation time is useful because, in a restore, the sessions at risk of losing their `/workspace` files are those created since the backup.